An IT lead at a mid-sized company wants a server job to handle Zoom account chores overnight, with nobody signing in to approve anything. She uses the Zoom plugin, a partner-built Claude plugin kept in the GitHub repository anthropics/knowledge-work-plugins, and wonders whether it has guidance for this. It does. Among the use cases in the plugin's general skill is a guide titled "Backend Automation with Server-to-Server OAuth", stored at `partner-built/zoom-plugin/skills/general/use-cases/backend-automation-s2s-oauth.md`. Its subject is automating Zoom account operations with Server-to-Server OAuth, shortened to S2S OAuth, which provides machine-to-machine authentication: one program proves its identity to Zoom without a person in the loop. The guide covers app setup, token caching, user provisioning, reports, Docker deployment, error handling and tests.